Lena, who manages a CI pipeline, passes a custom configuration file to Claude Code on the command line. After a hand edit left a syntax error in it, Claude Code refused to start at all. She was puzzled, because her file only switched the sandbox off.

Claude Code 2.1.323 changed start-up for this case. When a file given with `--settings` isn't valid JSON and contains a `sandbox` key, start-up stops. This holds even if the `sandbox` key is one that turns the sandbox off.

Both conditions were true for Lena: the JSON was broken, and a `sandbox` key was present. The value of that key made no difference. Correcting the syntax so the file is valid JSON removes the condition that halted start-up.